**We enabled the model router and now people's chats say "Auto" instead of the default model we configured. Did our setting get wiped?**

Your setting is still there. When a Claude Enterprise organization turns on the model router, which is in beta, Auto becomes the default in the unified Claude experience for members who have it. Auto takes the place of the organization default model, and of a custom role's default model too, in that experience.

The model you configured continues to apply in other products. Claude Code is one example: new conversations there still start on your organization or custom role default rather than on Auto.